**Got my Asana Client ID and secret. What's the exact command to hook the server up to Claude Code, and can I paste it into the Claude chat?**

Run it in your terminal, not inside a Claude prompt, because the secret is entered at a hidden prompt. This command adds Asana's V2 MCP server for the Asana plugin:

```bash
claude mcp add --transport http \
  --client-id YOUR_CLIENT_ID --client-secret \
  --callback-port 8080 \
  asana https://mcp.asana.com/v2/mcp
```

Put the Client ID from your Asana OAuth app in place of `YOUR_CLIENT_ID`. Leave `--client-secret` without a value, and Claude Code will ask you for the secret. The `8080` has to match the port in the redirect URL that you registered with Asana, `http://localhost:8080/callback`.